**Troubleshooting: making sense of Claude prompt eval scores**

These entries concern a prompt evaluation (eval) workflow, in which sample inputs are merged with a prompt, sent to Claude, and the responses are scored by a grader, typically on a scale of 1 to 10.

**Symptom: a response scored 4 and it is unclear whether that is a failure.**
On the typical scale a 4 is adequate, though it definitely leaves room for improvement. Poor responses are indicated by lower scores. At the top, 10 is reserved for a perfect answer with no room to improve.

**Symptom: the scores vary widely, such as 10, 4 and 9, and there is no overall verdict.**
Individual scores describe individual responses. Average them after all responses are graded to measure the prompt itself. For those three values the average is 7.66.

**Symptom: the prompt was edited, but nothing shows whether the edit helped.**
Improvement is judged against a baseline score, which is the average earned by the original prompt. Establish that score first. Then modify the prompt and run the entire process again: merge the dataset with the new prompt, collect Claude's responses, grade them and average. This is the fifth step of the workflow, "change prompt and repeat".

**Symptom: two prompt versions exist and the team disagrees about which to keep.**
Compare their eval scores, since the higher score identifies the version that performs better. From there two paths are open: use the better-performing version, or continue iterating in pursuit of an even higher score.